Rosa has been updating a token on her Linux VM by opening the file in an editor, and she wonders whether the proxy might read it half-written. For the self-hosted Agent Proxy for Claude Code, a small script does the job. She saves it on the proxy's VM as `/usr/local/sbin/save-agent-proxy-secret`, owned by root at mode 755:

```bash
#!/bin/bash
set -eu
umask 077
DIR=/etc/agent-proxy/secrets
[ -t 0 ] || { echo 'Run this in a terminal' >&2; exit 1; }
install -d -m 755 "$DIR"
read -rs -p 'Token: ' TOKEN
echo
[ -n "$TOKEN" ] || { echo 'No token entered' >&2; exit 1; }
TMP=$(mktemp -p "$DIR")
trap 'rm -f "$TMP"' EXIT
printf 'Bearer %s' "$TOKEN" > "$TMP"
chown agent-proxy:agent-proxy "$TMP"
mv "$TMP" "$DIR/example-api-token"
echo Saved
```

The script requires a terminal, reads the bearer token silently, writes a temporary file under `umask 077`, and gives it to `agent-proxy:agent-proxy`. The final `mv` replaces the file in one step, so the proxy reads only a whole value. Kubernetes installations skip this script.